**Worked example: publishing a skill version on Google Cloud (Anthropic managed)**

A developer has edited the SKILL.md file of an existing skill and wants to publish the change as a new version through Google Cloud (Anthropic managed). She sets `ANTHROPIC_GOOGLE_CLOUD_PROJECT`, `ANTHROPIC_GOOGLE_CLOUD_WORKSPACE_ID` and `SKILL_ID`, then calls the Create Skill Version endpoint:

```bash
curl https://claude.googleapis.com/v1/projects/$ANTHROPIC_GOOGLE_CLOUD_PROJECT/locations/global/workspaces/$ANTHROPIC_GOOGLE_CLOUD_WORKSPACE_ID/invoke/v1/skills/$SKILL_ID/versions \
    -H 'Content-Type: multipart/form-data' \
    -H 'anthropic-version: 2026-10-21' \
    -H "Authorization: Bearer $(gcloud auth application-default print-access-token)" \
    -F 'files[]=@/path/to/file'
```

The URL names the project, the `global` location and the workspace before `/invoke/v1/skills`. The `gcloud auth application-default print-access-token` command supplies the Bearer token.

**When the call works.** The response is a `SkillVersion` object, and she goes through its fields. `type` reads `"skill_version"`, the only value it ever has. `id`, `name` and `skill_id` are strings. `created_at` holds an ISO 8601 timestamp, such as `2024-10-30T23:58:27.427722Z`, of when the skill was created. Her form data had no description field, yet `description` is filled in, because the endpoint extracts it from the uploaded SKILL.md file.

**When the call fails.** Her script logs both the HTTP status and `error.details.error_code` from the response body. With status 503, the endpoint-specific code is `cmek_context_unavailable`. With status 400, the endpoint-specific code is one of `storage_quota_exceeded`, `organization_on_hold`, `cmek_key_network_blocked`, `cmek_key_disabled` or `claude_code_key_creator_not_member`. The script also has a default branch, since this endpoint can return the general HTTP errors as well as those six codes.